**The flags of `spire-server entry create`**

`spire-server entry create` registers a workload in SPIRE, a step every workload needs before federating with the Claude API. `-spiffeID` gives the workload's identity URI, `-parentID` gives the entry's parent, and each `-selector` names a runtime attribute to match.

```bash
spire-server entry create \
  -spiffeID spiffe://prod.example.com/ns/inference/sa/worker \
  -parentID spiffe://prod.example.com/spire/agent/k8s_psat/prod-cluster/NODE_UID \
  -selector k8s:ns:inference \
  -selector k8s:sa:worker
```

`NODE_UID` stands for a node's UID, so this parent covers a single node. Clusters running spire-controller-manager can skip the command and declare entries with the `ClusterSPIFFEID` custom resource.